`client.beta.environments.archive` is a one-way call in the Python and TypeScript SDKs for Claude Managed Agents (beta). It invokes ArchiveEnvironment, after which the environment is read-only. Sessions that already use the environment continue, while new sessions cannot reference it. Archived is the terminal state, and no unarchive operation exists. The Go method is `client.Beta.Environments.Archive`.

```http
POST /v1/environments/{environment_id}/archive
anthropic-version: 2026-10-21
anthropic-beta: managed-agents-2026-04-01
x-api-key: <key>
```